**We set telemetry options locally on a few laptops, and they stop having any effect after people sign in to Claude for Government. Also, if our collector goes down, will staff be locked out of Claude Desktop?**

The first part is expected. After a member signs in and the app loads their configuration from Claude for Government, that configuration becomes the only place it takes telemetry settings from. Anything set on the device itself is ignored, so make your changes on the admin portal's **Config** page.

An outage won't lock anyone out. If your OpenTelemetry collector refuses requests or can't be reached, Claude Desktop carries on working and members see no error. That also means members get no sign in the app that telemetry has stopped arriving.